**Designing a table for records I copy out of Anthropic's Compliance API. Is storing the raw JSON enough?**

Add four columns beside the raw record. They hold provenance metadata, meaning the details of where a record came from, and they support chain of custody (a documented trail of how the record was obtained):

- The source endpoint, for example `/v1/compliance/activities`.
- The query parameters sent, such as `limit=5000` and the `before_id` value.
- The timestamp of the export run.
- A content hash of that individual record.

The hash is per record, so each stored row gets its own value. Because the Compliance API's list endpoints return no checksum, your exporter computes the hash itself.